Seven operations for Playlists, seven for Videos, six for Channels, four for Permissions and a single one for files add up to 25 endpoint operations under five tags. Those 25 operations share 11 path templates, since one path such as `/video_management/channels` can accept several HTTP methods. These coverage figures describe the Zoom Video Management API as inventoried in `video-management.md`, a reference file of the Zoom plugin in Anthropic's knowledge-work-plugins repository.